"Real-time visibility and control across every endpoint" is the tagline of a product in the Claude Marketplace that handles security and management for endpoints, meaning an organization's devices. That product is Tanium Cloud. The marketplace files it under Endpoint Security and Management and marks it as "Powered by Claude".